`response.usage.iterations` provides the served-by signal for the Claude API's beta server-side refusal fallbacks, which re-run a declined request (such as one to `claude-fable-5-2`) on another model. An entry of type `fallback_message` shows that a fallback ran, even on sticky turns, which carry no `fallback` content block. The fallback model can itself refuse, so the Python check also tests `stop_reason`.

```python
fallback_ran = any(
    entry.type == "fallback_message" for entry in response.usage.iterations or []
)
if fallback_ran and response.stop_reason != "refusal":
    print(f"Served by {response.model}")
```